To compute downtime, a crossword-clue app pairs each "key broke" notice with the next "key fixed" notice and subtracts their timestamps. Some rows come out unpaired, and the durations disagree with the cloud logs.

Two properties of organization webhooks on the Claude API (beta, header `webhooks-2026-10-07`) explain this. First, either event about a customer-managed encryption key can be missed. `external_key.failed` may therefore show up twice in a row, and `external_key.recovered` may appear with no failure ahead of it. Second, `created_at` is the time of Anthropic's first attempt to send the event, not the time the key failed or recovered. It can carry fractional seconds, as in `2026-11-20T09:14:07.482913Z`.

The events can't serve as a downtime ledger. The handler should accept any sequence and, after returning `2xx`, pass `data.id` to `POST /v1/organizations/external_keys/{external_key_id}/validate` to start checking the key.